A verified organization's red-team note-taking app logs five token counters per day, but its billing script multiplies everything by just two prices. The totals never match what Claude Mythos 5.1 actually costs.

Claude Mythos 5.1 has five separate prices per million tokens (MTok), because prompt caching, which stores prompt content for reuse, bills writes and reads at their own rates. Here is one sample day:

| Counter | Price / MTok | Usage | Cost |
| :-- | :-- | :-- | :-- |
| Input | $10 | 2M | $20.00 |
| Output | $50 | 0.4M | $20.00 |
| 5-minute cache write | $12.50 | 1M | $12.50 |
| 1-hour cache write | $20 | 0.5M | $10.00 |
| Cache read | $0.25 | 8M | $2.00 |

The day totals $64.50. Writes cost more than plain input and reads cost far less, so charging all three at $10 distorts the result. These figures belong to Claude Mythos 5.1; cache read pricing differs from model to model.